Defining a tool by value in the middle of a Claude Messages API conversation uses a `tool_addition` block whose `tool` is a `tool_definition`, with the same object that a `tools` entry holds placed in `definition`. A later `tool_addition` can also point back to a tool that an earlier part of `messages` defined. Both options depend on the `inline-tools-2026-09-15` beta. When the inline definition is an `mcp_toolset`, a second beta is needed as well: `mcp-client-2026-09-15` or a later MCP beta.

```json
{
  "type": "tool_addition",
  "tool": {
    "type": "tool_definition",
    "definition": {
      "type": "custom",
      "name": "lookup_order",
      "input_schema": {"type": "object"}
    }
  }
}
```